Anyone inspecting the structure of a designed binder on its target should know that the file is a design model. It is neither a later prediction nor an experimental structure. What it captures is the complex in the form that left the design pipeline, in PDB or mmCIF format, with the target in one chain and the binder in another. Every design in the panel has one such file, and the Binder Gauntlet guide in anthropics/life-sciences places them in the `models/` folder of the working directory.